Side-by-side timing is the comparison method that `/claude-api latency-optimize`, the latency workflow of the claude-api skill, requires for every proposed change. The application's current setup and the changed setup are both timed in a single run, on identical tasks, from one client. A figure recorded on an earlier occasion is never accepted as the baseline. The requirement exists because Claude API latency varies with traffic load and time of day, so an older number may reflect different conditions rather than a different setup.